Starting an investigation with @Claude in Slack needs no detailed brief. A responder can type a single line like "@Claude is this alert real?" or "@Claude investigate why the site is down", or can paste a link to an alert, monitor or dashboard and ask what's going on. Inside an incident channel the request can go anywhere; in a monitoring channel it goes as a reply in the thread of the alert. The claude-tag-oncall skill that expands such short prompts is `incident-investigate`.